**Q: If I botch the `toolPolicy` on a managed MCP server, the whole server just disappears from Claude Desktop, correct? Separately, why were my users asked to sign in to connectors again?**

It used to be dropped. For third-party (3P) deployments, Claude Desktop v2.37337.1 (2026-10-13) changed `managedMcpServers` so that an entry with a malformed `toolPolicy` is kept, with that tool, or every tool, blocked and a configuration error reported.

The sign-in prompt came from the same release. OAuth-protected MCP connectors asked users to sign in again once after the update, and they ask again whenever a connector's URL changes.